Claude's connected apps, the services a person has linked to Claude, sometimes overlap in what they can do. When two of them can handle the same request, Claude presents both and leaves the choice to the person. With Booking.com and TripAdvisor both connected, a request for help planning a trip brings up the pair. Claude does not quietly default to one; it waits for the person's pick and continues with that app.